A configuration file for a film-festival programming assistant has a row of empty slots, one opt-in flag per capability, which the developer expects to fill as the agent grows. The service calls Claude Platform over raw HTTP.

Most of those slots can be deleted. In Claude Managed Agents (beta), the single header `managed-agents-2026-04-01` enables eleven features: Agents, Environments, Sessions, Events, Session Resources, Session Threads, Outcomes, Multiagent, Vaults, Credentials and Deployments.

```
anthropic-beta: managed-agents-2026-04-01
```

Memory Stores is absent from that list. Its endpoints use `agent-memory-2026-07-22` in place of the general header, and a memory store request carrying both returns a 400. The festival's file needs two entries, chosen per request. Attaching a memory store to a session is a session call and falls under `managed-agents-2026-04-01`.